**Adding many examples to improve performance**

Giving Claude examples is perhaps the best way to improve its performance, according to the Claude Cookbook's synthetic test data recipe from August 2024. That recipe encourages putting a large number of them into a prompt, built from Claude-generated test inputs paired with ideal outputs known as golden answers. It tied the advice to a then-new development, stating that no earlier time had been better for loading a prompt with examples. The development it credited was the arrival of prompt caching.